**Availability and ZDR eligibility of progress updates**

Progress updates, the notes that models such as Claude Opus 5.6 write between tool calls, have beta status everywhere they are offered: the Claude API, Claude Platform on AWS, Amazon Bedrock, Amazon Bedrock's bedrock-runtime, Microsoft Foundry, and Claude Models on Google Cloud in both Anthropic-managed and Google-managed forms. The feature is eligible for zero data retention (ZDR), though restrictions apply to Covered Models. On bedrock-runtime, the beta name belongs in the request body:

```json
"anthropic_beta": ["thinking-display-updates-2026-08-18"]
```